**Memory in Claude Managed Agents: the four-step build**

Memory in Claude Managed Agents (public beta) lets an agent remember users through four steps. First, the application creates a memory store, a persistent set of files, for the customer. Second, it attaches that store to each session through `resources`. Third, Claude reads and writes files under `/mnt/memory/` as it learns new preferences. Fourth, the application inspects those files through the Memory API. To serve many users, the application can map its own user IDs to memory store IDs, so that each returning person gets the right store.